`history_length` is a variable in the chat loop of the Python client from the 2026-07-28 Model Context Protocol (MCP) client tutorial. It records how many messages exist before a query starts. If `process_query`, the method that talks to Claude and runs tools, raises an exception, the loop deletes everything added from that point on and prints the error. A follow-up then doesn't resend the failed query, and the session continues.

```python
history_length = len(self.messages)
try:
    response = await self.process_query(query)
    print("\n" + response)
except Exception as e:
    # Drop the failed query so a follow-up doesn't send it again.
    del self.messages[history_length:]
    print(f"\nError: {str(e)}")
```